**Choosing a Deepgram SDK or resource: a decision guide**

The Claude Cookbooks repository on GitHub (anthropics/claude-cookbooks) has a third-party entry for Deepgram under `third_party/Deepgram`, headed "Deepgram <> Claude Cookbooks". Its README gathers what it calls "some of our favorite resources for getting started." This guide sorts them by need.

*If you want a library for your language.* An SDK, or software development kit, is a package for calling a service from code. The README lists four Deepgram SDKs, each hosted in the deepgram GitHub organization. Pick the one that matches your stack:

- For Python, the repository is `deepgram-python-sdk`.
- For Node, it is `deepgram-node-sdk`.
- For .NET, it is `deepgram-dotnet-sdk`.
- For Go, it is `deepgram-go-sdk`.

*If you want a playground for the API.* The README points to the API Playground at playground.deepgram.com.

*If you prefer to begin from an existing application.* Starter apps are collected in a separate GitHub organization, deepgram-starters, rather than in the deepgram organization that holds the SDKs.

*If you need written material.* Deepgram's documentation is hosted at developers.deepgram.com, and its blog posts are published at deepgram.com/learn.

The Claude Cookbooks' own examples are written primarily in Python, and the Python SDK is the first of the four that the Deepgram README names. Developers working in Node, .NET or Go have a listed SDK of their own.